**In claude.ai our owner picked "Any value" for a tag. So through the Admin API literally every string is allowed on a Claude Enterprise project?**

Not quite. That setting appears on the project tag key object as `allow_any_value`, which controls the values a project can take for that tag key (claude.ai calls a tag key a "tag"). **Any value** corresponds to `true`, and it allows any valid value except archived values. The other setting, **Predefined values only**, corresponds to `false` and allows only the values on the tag key's own list. Read the field when you list tag keys: with `false`, a code such as `CC-4410` has to be on the list before a project can take it. Project tags are in beta.